**`system.message` pitfall: pending tool events**

`system.message` has a timing trap in Claude Managed Agents (beta). While a session sits idle with the `requires_action` stop reason, the API rejects the event when it's sent alone and when it's sent with a `user.message`. The rejection lasts until you resolve the pending tool events. Sessions with async tools get one exception: they can accept a `user.message` that has the `system.message` after it. That exception doesn't extend to a standalone system message.